**Quick history check: when did Anthropic first offer half-price asynchronous processing on the Claude API?**

That was October 8, 2024, the day the Message Batches API became available in beta. It was introduced as a way to process large batches of queries asynchronously in the Claude API for 50 percent less cost. Asynchronous here means the queries are submitted as a group and processed without your code waiting on each reply, which fits bulk work such as an overnight run.

The October date marks the beta only. On December 17, 2024, the Message Batches API became available without a beta header, again described as costing 50 percent of the standard API cost.